December 7, 2026 is the dividing date for expiry on paid Claude plans (Pro, Max, and Ultra). Credits bought earlier have no expiration. Those bought on that date or later, whether as a one-time purchase, a usage bundle, or an auto-reload purchase, generally last 12 months from purchase, after which any unused amount leaves the balance. Certain countries may have different dates, as covered in Anthropic's Consumer Credit Terms. These rules govern usage credits, the pay-as-you-go credits for going past plan limits.